**Q: In Claude for Manufacturing onboarding, how are connector options for an unsupported system worked out? Web search first, I assume?**

No, search comes second. The connector options step of the `onboarding` skill checks each system in a fixed order of three rungs and stops at the first rung that answers:

1. **The registry.** It looks for the system's row in the plugin's registry of known systems.
2. **A search.** If the registry has no row, it searches for an MCP server published by the vendor.
3. **The access tier.** If there is no MCP, it gives the registry's access tier for that kind of system, such as REST API or export.

A system that the registry already answers for is therefore never searched.